Read-only access is the level of access that Claude Code gets to Intercom workspace data, such as conversations, contacts and companies, when a workspace is linked through the Claude marketplace integration. That data can be retrieved and analyzed but not changed over this link. The link runs through Intercom's MCP server, where MCP stands for Model Context Protocol, and the component that connects to the server is the Intercom plugin for Claude Code.